`/regulatory-legal:matter-workspace new <slug>`, from the regulatory-legal plugin in Anthropic's claude-for-legal repository, creates three files once its intake interview is finished. It writes `matters/<slug>/matter.md` from a template, seeds `matters/<slug>/history.md` with a single "Opened" entry, and creates an empty `matters/<slug>/notes.md`. The slug is the matter's short name. The skill tells Claude not to auto-switch to the new matter and to ask:

```
Want to switch to `<slug>` now? (`/regulatory-legal:matter-workspace switch <slug>`)
```